An administrator of Claude Desktop on 3P may see a `SessionStart` hook or an MCP server run for a session in which no message was ever sent. This happens because the app can launch a new session while the first message is still being typed, which is called early start. Claude itself waits: its first turn comes only after the user sends the message. There is no configuration key to disable this behavior.